An IT administrator at a publishing house reviews a pull request that adds an automated risk question. She wants to know what may be written for the model that answers it, and whether her organization's model restrictions still hold.

The file is the `def.yml` of a custom classifier in Claude Approvals, which is in public beta for Team and Enterprise plans. A custom classifier is a question about a pull request that a Claude model answers, and the required `model` key chooses that model. The key takes a model family in lower case, such as `opus` or `sonnet`:

```yaml
model: sonnet
```

It also accepts the exact Claude API ID of a generally available model. Whichever form is used, the model has to support auto mode. Her restrictions do hold: the organization's list of allowed models applies to these classifier runs.